Getting a report back after uploading a plugin marketplace zip does not show that the zip was usable, so client code should read the `valid` field. An archive that cannot be read as a marketplace still yields a validation report, with `valid: false`, in place of a refusal. This is how `POST /v1/organizations/plugin_marketplaces/validate_archive` (Validate Plugin Marketplace Archive) behaves in the Plugins API, which serves Claude Enterprise organizations that have not enabled HIPAA readiness.